Clients, users and account settings in Harvest each have at least one tool name available to Claude. Account settings appear in `get_account_settings` and users appear in `list_users`, while clients have two tools, `list_clients` and `create_client`. These four are listed for Harvest, the Claude marketplace plugin for tracking time and reviewing projects, budgets and invoices.